# Worked example: choosing an SDK version for a per-project cost dashboard in PHP

Priya is building an internal dashboard with the Anthropic PHP SDK (`anthropic-sdk-php`). It must show usage and cost per claude.ai Project, roll projects up by tag, and display the health of the company's telemetry destinations. She works through the requirements one at a time.

**Cost per project.** Filtering and grouping the usage and cost reports by claude.ai Project came in version 1.20.0 (2026-12-10).

**Roll-ups by tag.** That release added Project tags to the Admin API and let the same reports filter and group by Project tag. One version covers both needs.

**A list of projects.** For the project picker she considers the analytics list of projects in the new projects experience. It was added as a beta in 1.17.0 (2026-12-03), alongside the `organization_url_fetch_disabled` error code.

**Large reports.** Cost report size limits got their own error codes in 1.15.0 (2026-11-30), so her report fetcher should handle them. The same release added `api_key_requester_unconfirmed` to the Admin API and `user_profile_cleared` to workspace updates; she adds both to her shared error handler.

**Telemetry panel.** Version 1.20.0 added `delivery_health.traces` to beta telemetry destinations, which gives the panel its data.

**Request options.** She wants to attach middleware through the options of a request, and 1.20.0 added `withMiddleware()` to `RequestOptions`.

The latest version on her list is 1.20.0, so that becomes the dashboard's minimum requirement.